**The refresh failure that a retry loop must leave alone**

Sending a customer's refresh token again at the wrong moment can end their link in Claude Platform Linked billing (Claude Platform OAuth, in beta). A replaced token that reaches `auth.claude.com` after 30 seconds ends the connection, every token is revoked, and nothing can bill the customer until they link again. Anthropic's Python refresh sample therefore has a dedicated signal for a token that has to stay unsent, and a catch-and-retry wrapper around `refresh_connection()` is the wrong response to it. That signal is the exception `RefreshOnHoldError`.

```python
try:
    access_token, expires_at = refresh_connection(connection_id)
except RefreshOnHoldError:
    raise  # don't retry: the refresh token must not be sent again
```